**Our team writes React. I've been told Code Simplifier follows React best practices when it cleans things up. Can anyone confirm that, and does it follow other conventions too?**

That is correct. The Claude plugin marketplace listing for Code Simplifier says the agent follows established coding standards, and React best practices are among the ones it names. Two others are named alongside: ES modules, and function declarations with explicit returns. The listing introduces these three with the word "including," so it presents them as examples of the standards followed and not necessarily as the complete set. They guide the agent as it refines code for clarity, consistency and maintainability while keeping the original behavior.